The registry entry proposed by the use-case-triage skill (ai-governance-legal plugin, Anthropic's claude-for-legal repository) is a single table row with four columns: the use case description, a status of Approved, Conditional or Never, the conditions if any, and the reason if the status is Never.

```
| [Use case description] | [Approved/Conditional/Never] | [Conditions if any] | [Reason if Never] |
```

The row is meant to be added under "Use case registry" in `~/.claude/plugins/config/claude-for-legal/ai-governance-legal/CLAUDE.md`.